An empty listing is the goal at the end of removing a Claude Enterprise MCP tunnel's Helm install: with its Secrets deleted, `kubectl -n mcp-tunnel get pods,secrets` shows nothing of it, though renewal pods may stay on Argo CD. A failed setup Job is cleared with its related objects:

```bash
kubectl delete job,sa,role,rolebinding,netpol -n mcp-tunnel \
  --field-selector metadata.name=mcp-tunnel-setup
```

When an object still won't go away under Argo CD, open it, for instance with `kubectl edit`, and remove the finalizer `argocd.argoproj.io/hook-finalizer`.